An operations team is building a back-office agent on Claude Sonnet 5.6 that clicks through an inventory application and updates stock records. They want guidance on keeping edits to what was asked and on how the agent reports its work, and they have so far relied on generic prompt advice.

Claude Sonnet 5.6 has its own guide on Claude Platform, "Prompting Claude Sonnet 5.6", which should be read before the general techniques. Its topics are effort, reducing thinking, unrequested changes, research and long agent tasks, computer use, progress updates and reports, system prompt rules, formatting instructions, and safeguard refusals.

The team can map its needs onto that list. Operating the inventory application falls under computer use, limiting edits falls under unrequested changes, and the end-of-run summary falls under progress updates and reports. The standing instructions they give the agent relate to system prompt rules.